An HR coordinator at a hotel group is arranging tomorrow's dismissal meeting and wants a list of what must be ready beforehand. The default memo template of the termination-review skill, in the employment-legal plugin of Anthropic's claude-for-legal repository, ends with one:

```markdown
- [ ] Final paycheck ready, correct amount, delivered per researched rule
- [ ] Continuation-coverage notices (COBRA / state analogs) prepared
- [ ] [State] unemployment notice prepared
- [ ] Severance agreement (if applicable) with the consideration period
      required for this specific situation
- [ ] Return of property / access cutoff coordinated
- [ ] [etc.]
```

Paycheck delivery and the consideration period point back to researched rules because the skill researches them per review. If the configured role is Non-lawyer, Claude asks whether an attorney has reviewed the termination before marking the checklist ready.